Aisha's internal dashboard shows exactly 20 federation rules, although she knows her organization has around 60. She sent the request with no query parameters and assumed that everything would come back at once.

Twenty is the default page size. On the Claude API's List Federation Rules endpoint (`GET /v1/organizations/federation_rules`, beta organization API), the optional `limit` query parameter sets the number of results per page. It defaults to 20 and accepts values from a minimum of 1 to a maximum of 100.

```bash
curl "https://api.anthropic.com/v1/organizations/federation_rules?limit=100" \
    -H 'anthropic-version: 2026-10-21' \
    -H "Authorization: Bearer $ORG_ADMIN_TOKEN"
```

Since 100 is the ceiling, a larger organization needs further requests that pass `next_page` back as `page`. Aisha authenticates with an OAuth access token scoped to `org:admin`; an Admin API key would not be accepted.